Searching for a dashboard, summarizing it or patching it from Claude Code is the job of the Dashboards tools, and listing or retrieving datasources falls to the Datasources tools. For running queries and exploring metrics there are Prometheus tools, and for analyzing logs and metrics there are Loki tools. All four categories are part of the Grafana (self-hosted) plugin for Claude Code.